# Runbook: pausing Claude in a Slack channel and undoing the pause

**Applies to:** the Claude Tag API, a beta API for Claude Enterprise organizations that manages Claude's settings in Slack. Commands use the Anthropic Python SDK and the channel's `slch_` ID.

**Pause.** Store `false` for `enabled`, the setting that switches Claude on or off (`Enabled` in C# and Go):

```python
import anthropic

client = anthropic.Anthropic()

channel = client.beta.organization.claude_tag.slack_channels.update(
    "slch_011CZkZmRt4vNq8sHbYw2KdX",
    settings={"enabled": False},
)

print(channel.settings.enabled)
```

Confirm that the printed value is `False`. No other setting on the channel changes.

**Undo.** To hand the decision back to the workspace and the organization's Slack defaults, clear the stored value:

```python
channel = client.beta.organization.claude_tag.slack_channels.update(
    "slch_011CZkZmRt4vNq8sHbYw2KdX",
    settings={"enabled": None},
)
```

`None` is sent as `null`, which makes the channel inherit the setting again. Removing a stored `false` can turn Claude on, so check with the channel's team before running it.

**Don't widen the undo into a full reset.** Two risks come with clearing more than `enabled`:

- The guest policy sets what Claude does while a Slack guest is present. Clearing a policy of `restrict` can let Claude answer with a guest in the channel.
- The channel's environment may be a restricted runner pool, which only some members may use and which an organization owner picks in claude.ai. A request that clears a stored environment of that kind fails with `400`. The API then saves none of the settings in the request, so `enabled` would remain `false` and Claude would stay off.